# How to build and run the Zoom Video SDK bot on Linux

The partner-built Zoom plugin in Anthropic's knowledge-work-plugins repository includes a session-join example for the Zoom Video SDK on Linux. The example is a C++ program, `ZoomVideoSDKBot`, that joins a Video SDK session. These steps take it from the SDK archive to a running process.

**1. Unpack the SDK.** Extract the archive and move into the directory it provides.

```bash
tar -xf zoom-video-sdk-linux_x86_64.tar.xz
cd zoom-video-sdk-linux_x86_64
```

**2. Put the Qt5 libraries in place.** Copy them from the samples folder into `lib`, then give each `libQt5*.so.5` file a symlink without the `.5` version suffix.

```bash
cp -r samples/qt_libs/Qt/lib/* lib/
cd lib
for lib in libQt5*.so.5; do
    ln -sf $lib ${lib%.5}
done
cd ..
```

**3. Compile with CMake.** Create a `build` directory, configure the project from there, and run `make`.

```bash
mkdir build && cd build
cmake ..
make
```

**4. Obtain a token.** Joining a session requires a JWT, a signed token generated from your SDK key and secret. The example supplies Python and Node.js scripts for this. Store the result in a shell variable.

```bash
JWT_TOKEN="your.jwt.token.here"
```

**5. Start the bot.** The executable is run from `bin`, not from `build`. Add the SDK library directory to `LD_LIBRARY_PATH` first, then pass three arguments in order: session name, user name and token.

```bash
cd ../bin
export LD_LIBRARY_PATH=$LD_LIBRARY_PATH:../lib/zoom_video_sdk
./ZoomVideoSDKBot "test-session" "Linux Bot" "$JWT_TOKEN"
```

Here the session is `test-session` and the bot's user name is `Linux Bot`.